**`Please run /login · API Error: 401` behind an LLM gateway**

`Please run /login · API Error: 401`, `Not logged in`, and `Invalid API key` are Claude Code messages that, when the LLM gateway log also holds a `401`, call for one question: who wrote the `401`? If the gateway produced it, fix the developer key or the header that carries it. If it came from `api.anthropic.com` or from the provider's endpoint, fix the provider credential that the gateway holds.